**Two models, one response: how do I tell which tokens get which price?**

*With the advisor tool there's an executor and an advisor. How is billing split?*

Look at the `type` of each entry in `usage.iterations[]`. The Claude API's beta advisor tool runs each advisor consultation as its own sub-inference and reports it there. Entries typed `"message"` belong to the executor, the model doing the task, and are charged at its rates. Entries typed `"advisor_message"` are charged at the advisor model's rates and include a `model` field identifying it:

```json
{
  "type": "advisor_message",
  "model": "claude-opus-5-6",
  "input_tokens": 823,
  "cache_read_input_tokens": 0,
  "cache_creation_input_tokens": 0,
  "output_tokens": 1612
}
```

Here all the listed tokens are billed as `claude-opus-5-6` usage.